**Q: Zoom plugin for Claude: the workflows are skills now, not commands. Correct?**

Correct. The partner-built Zoom plugin in the GitHub repository anthropics/knowledge-work-plugins helps with planning, building and debugging Zoom integrations. Its changelog, under the "Unreleased" heading, says the plugin "converted command-style workflows into `SKILL.md`-based workflows under `skills/`". A workflow is therefore defined by a `SKILL.md` file inside the `skills/` directory. The README still presents them as slash workflows and links each one to its file. For example, `/start` points to `skills/start/SKILL.md`, `/setup-zoom-oauth` points to `skills/setup-zoom-oauth/SKILL.md`, and `/build-zoom-bot` points to `skills/build-zoom-bot/SKILL.md`.